The operations director at a travel company doesn't want employees telling Claude to go ahead without ever asking, especially on recurring jobs and when it browses websites. So far the rule exists only as a line in the staff handbook.

Claude Enterprise has an organization setting for this: Allow "Skip all approvals" mode, found in Organization settings. With it off, users can't let Claude act without asking for approval, and that includes using tools, editing files, and browsing websites.

In the new unified Claude experience, which admin settings list as Chat and Cowork unified, the setting specifically applies to scheduled tasks and the built-in browser. Those are the two areas the director is worried about. A separate setting, Allow "Automatically approve" mode, governs whether users can let Claude approve actions on its own.